Anthropic's Legal team created prototype "phone tree" systems, according to the July 24, 2025 article "How Anthropic teams use Claude Code". The prototypes were meant to help team members connect with the right lawyer at Anthropic. Anthropic presented them as a demonstration of how departments could build custom tools without traditional development resources.